An operations engineer supporting a restaurant-ordering assistant on Claude Platform on AWS needs to switch on the organization's activity history, so a teammate can see when Anthropic staff viewed its data. Before asking the AWS administrator for access, she wants the exact permission and location.

The setting is the Compliance API, which must be on to read Access Transparency's `anthropic_access` events from the Activity Feed. She turns it on with the **Compliance API** toggle on the Compliance page in the Claude Console, at https://platform.claude.com/data-controls/compliance.

Her IAM principal needs the `aws-external-anthropic:UpdateComplianceSettings` action on `Resource: "*"`. The `AnthropicFullAccess` policy includes this action, so a principal with that policy already has it.

Reading the feed afterward relies on a different action: the teammate's principal needs `aws-external-anthropic:ListComplianceActivities`.